Why can't a profile be trusted to steer every `ant` CLI command to a self-hosted Claude Managed Agents server? Two behaviors illustrate the answer. Commands under `ant beta:worker` disregard `--profile`, so passing `--profile cma-server` (the profile from terminal login) does nothing for them. The remaining commands give up the active profile after a developer runs `ant auth logout`. Such requests can go to `api.anthropic.com` and take any key or secret along. The safeguard sits in the environment: `ANTHROPIC_BASE_URL`, exported with the server URL that the login used.